Declare first, then serve: that is the order of work when a Claude Managed Agents (beta) agent gets tools from a Model Context Protocol (MCP) server wrapped as custom tools. Both steps talk to one and the same MCP server, yet they run in different places with different credentials. The serving step runs in the self-hosted sandbox worker, which presents the environment key. The declaring step is a script kept off the worker host, run where agents are normally created, and it authenticates with your Claude API key, `ANTHROPIC_API_KEY`.